The search-strategy skill of Anthropic's enterprise-search plugin gives Claude rules for choosing between two search modes when it writes sub-queries. Semantic search, which takes a natural language description or question, is preferred for conceptual questions ("What do we think about..."), for questions where the exact keywords are unknown, and for exploratory queries. Keyword search is preferred for known terms, project names and acronyms, for exact phrases that the user quoted, and for filter-heavy queries that use `from:`, `in:` or `after:`.